According to Anthropic's Code Modernization Playbook, comprehensive audit trails and role-based access controls in agentic coding tools maintain governance and compliance requirements. The playbook also says that integrating with secure cloud enterprise AI deployments, including Amazon Bedrock and Google Vertex AI, provides flexibility while maintaining security standards. Both points fall under its "Secure by design" capability.